`matter.md` is the file that describes a single matter in the matter-workspace skill of the privacy-legal plugin, from Anthropic's claude-for-legal repository. Its template opens with a work-product header, which follows the plugin config's `## Outputs` section and differs by role. The title and basic fields come next:

```markdown
# Matter: [Client] — [short description]

**Slug:** [slug]
**Opened:** [YYYY-MM-DD]
**Status:** active
**Confidentiality:** [standard / heightened / clean-team]
```

Six sections follow: Parties (client and counterparty), Matter type, Key facts, Matter-specific overrides, Related matters and Notes on confidentiality.